**400 error after upgrading: document in an assistant turn**

We seed conversations by putting a `document` block in an `assistant` message. I assumed documents could go in any role. Since switching the Claude API to version `2026-10-21`, these requests fail. Why?

**Answer:** Version `2026-10-21` rejects that layout. When a `document` block sits directly in an `assistant` message, the Messages API responds with a 400 error. Move the document into a `user` message.

The restriction concerns direct placement only. A document that is nested within some other block remains valid. The typical case is a web fetch tool result that Claude returned earlier, which you can keep sending back in the conversation history. The same rule holds for token counting and for requests in Message Batches created with `2026-10-21`.